**Q: Checking my reading of the Zoom plugin's Windows auth listener template: the function I pass to the constructor doesn't run if authentication fails. Correct?**

Correct. In the Zoom plugin's Windows Meeting SDK template, the `AuthServiceEventListener` constructor takes a function pointer, `void (*onComplete)()`, and stores it in the private member `onAuthComplete`. `onAuthenticationReturn(AuthResult ret)` calls it only when `ret == AUTHRET_SUCCESS` and the pointer is non-null. For any other result, the method logs the failure along with the value of `ret`.

```cpp
void AuthServiceEventListener::onAuthenticationReturn(AuthResult ret) {
    if (ret == AUTHRET_SUCCESS) {
        std::cout << "[AUTH] Authentication successful!" << std::endl;
        if (onAuthComplete) {
            onAuthComplete();
        }
    } else {
        std::cout << "[AUTH] Authentication failed: " << ret << std::endl;
    }
}
```